Before his lab group starts using its sample inventory with Claude, Dr. Okafor wants to know one thing: can the chat only look at the Airtable data, or can it also change it?

The Airtable connector for Claude can do both, and its tools, the named operations shown on its Claude marketplace listing, divide along that line. Six tools create or change data: `create_field`, `create_records_for_table`, `create_table`, `update_field`, `update_records_for_table` and `update_table`. Together they cover fields, records and tables, each with a create tool and an update tool.

The tools for finding and reading data include `list_bases`, `search_bases`, `list_tables_for_base`, `get_table_schema` and `list_records_for_table`. These names run from bases to the tables in a base, then to a table's schema and its records. Dr. Okafor can tell his group that the connector both reads the inventory and writes to it.